Two services at a marathon organizer upload files for Claude, and their responses disagree. The newer PHP service reports an empty expiry for the permanent course map notes. The older one returns no expiry field for such files at all, only for race-day bulletins that have a time limit.

The difference is a header. Claude Files API requests that send the old beta header `files-api-2025-04-14` get `expiresAt` back only when an expiry was set. The Files API is out of beta, and with `$client->files` in Anthropic PHP SDK 0.43.0 or later and no header, a file without an expiry reports `expiresAt` as `null`. Moving the older service off the header lets both read the value the same way:

```php
echo $file->expiresAt?->format(DATE_ATOM), "\n";
```

Here `$file` is the object returned by `$client->files->upload()`.